**`thread_continue_in_flight` (400)**

`thread_continue_in_flight` is an `error_code` for message threads, the beta Claude Messages API feature (header `message-threads-2026-08-12`) that lets each turn send only new messages plus the previous response `id`. It comes with status 400 and means that another continue request from the same response `id` is still running. That request is usually your own earlier attempt. Let it finish and continue from its response `id`, or replay by sending the full conversation in a new create request.